**Question: In which situations does Claude Code Review post a tip rather than a review?**

With **Show tips on pull requests** on, which is the default, Claude posts a short tip comment in four cases where no review starts.

In a repository set to Manual, the tip explains how to request a review with a comment.

On a pull request from a fork, it says that a maintainer can request the review.

When a bot comments `@claude review`, or someone without write access comments it on someone else's pull request, the tip explains who can request a review.

If the GitHub organization isn't linked to your Claude organization, the tip says that reviews are paused and how to link it.